Renée has inherited a platform where team allowances for Claude were set by several people over many months. She wants to see every group-level ceiling, then change the daily one for contractors.

The Claude apps gateway admin API covers both steps at one path. `GET /v1/organizations/spend_limits` lists configured caps and accepts `limit`, `after_id`, `before_id`, and `scope_type`, whose value is `organization`, `rbac_group`, or `user`:

```bash
curl -sS "https://claude-gateway.internal.example.com/v1/organizations/spend_limits?scope_type=rbac_group" \
  -H "x-api-key: $GATEWAY_ADMIN_WRITE_KEY"
```

`POST` to the same path creates or updates the cap for a `{scope, period}` pair, so posting a pair that already exists changes it. This sets $100 per day, written in USD cents, for each contractor:

```bash
curl -sS https://claude-gateway.internal.example.com/v1/organizations/spend_limits \
  -H "x-api-key: $GATEWAY_ADMIN_WRITE_KEY" \
  -H "Content-Type: application/json" \
  -d '{"scope": {"type": "rbac_group", "rbac_group_id": "contractors"}, "amount": "10000", "period": "daily"}'
```

The gateway needs an `admin:` block in `gateway.yaml` to serve this API.